The Policy area in Organization settings is where an Owner on a Claude Team or Enterprise plan enables skills, which are directories of instructions, scripts, and resources that Claude loads for specific tasks. Two controls must both be on for the organization: Cloud code execution and file creation, and the switch for plugins and skills. A member who can't find skills should ask an Owner to turn on both. Enterprise adds a further condition: if a user has custom roles, at least one of them must include Code execution and file creation.